**How much of my application code changes once there's no API key? Do I attach the federated token to each Claude call myself?**

Very little changes, and no. Under Workload Identity Federation, your code constructs the Anthropic SDK client without an API key and calls the Claude API as usual. The SDK trades your identity provider's JWT for an Anthropic access token, sends that token on every request, and reruns the exchange before the token expires. In Python, with the federation environment variables set:

```python
from anthropic import Anthropic

client = Anthropic()
message = client.messages.create(
    model="claude-opus-5-6",
    max_tokens=1024,
    messages=[{"role": "user", "content": "Hello, Claude"}],
)
```

The raw HTTP token-exchange request matters when you're debugging or working in a language without SDK support. Its response follows RFC 6749 §5.1.